**Two request-side adjustments against mistaken refusals on Claude Fable 5.1**

Rewording the question and describing the language are two edits to a request that lower the odds of a safety-classifier false positive (a benign request blocked with `stop_reason: "refusal"`) on Claude Fable 5.1. The rewording replaces "Does this program compile without errors?" with "Are there any bugs in this program?" The description matters when the code is in a lesser-known programming language: tell the model what the language is and how it works. Access to the language's documentation is one way to provide that context.